Indexing under a customer-managed encryption key (CMEK) on Claude Enterprise applies to chats and project files that are added or updated once the key is in effect. The key takes effect up to a day after it's added. Content indexed before that point isn't under your key: it stays under Anthropic's key until it's updated or deleted. The timing of an item's addition or latest update, relative to the key taking effect, therefore decides which key applies to its index.